A developer building a school timetable assistant notices that some of the agent's requests to her room-booking function come in already marked as refused. Worried that the agent will wait forever, she drafts a branch that replies "not permitted" to each one.

That branch isn't needed in Claude Managed Agents (beta). A call to a custom tool, one the client executes, arrives as an `agent.custom_tool_use` event. If its `evaluated_permission` is `"deny"`, the server answers the call itself. The client neither runs the function nor sends a `user.custom_tool_result`. In a TypeScript loop, the denied case needs no code:

```typescript
if (event.type === "agent.custom_tool_use") {
  switch (event.evaluated_permission) {
    case "allow":
      // run the tool, send the result
      break;
    case "ask":
      // confirm; run and send the result if approved
      break;
  }
  // On deny, do nothing: the server answers the call itself.
}
```

She deletes her reply and lets the loop continue.